**One turn of a manual tool loop in Go, from response to next request**

A manual tool loop is code that calls the Claude API, runs the tools that Claude asks for and sends the results back. With the Anthropic Go SDK, one pass has a reading half and a writing half. The example uses a custom tool whose input is a single order number, and `lookupOrder` stands for the application's own function.

```go
messages = append(messages, resp.ToParam())

if resp.StopReason != anthropic.StopReasonToolUse {
    break
}

results := []anthropic.ContentBlockParamUnion{}
for _, block := range resp.Content {
    switch variant := block.AsAny().(type) {
    case anthropic.ToolUseBlock:
        var in struct {
            Order int `json:"order"`
        }
        if err := json.Unmarshal([]byte(variant.JSON.Input.Raw()), &in); err != nil {
            log.Fatal(err)
        }
        results = append(results,
            anthropic.NewToolResultBlock(block.ID, lookupOrder(in.Order), false))
    }
}
if len(results) == 0 {
    break
}
messages = append(messages, anthropic.NewUserMessage(results...))
```

Reading starts with `StopReason`, which is tested against `anthropic.StopReasonToolUse` to decide whether the loop ends. Next, `block.AsAny()` exposes the concrete variant behind each `ContentBlockUnion`, and `variant.JSON.Input.Raw()` supplies the tool input as a JSON string for `json.Unmarshal`.

Writing adds two entries to the history. The assistant's `Message` becomes a `MessageParam` through `resp.ToParam()`. The results, each built by `anthropic.NewToolResultBlock(id, content, isError)`, become a user turn through `anthropic.NewUserMessage(blocks...)`.

Two Anthropic-defined tools also depend on local handling of `tool_use`: bash, declared as `{OfBashTool20250124: &anthropic.ToolBash20250124Param{}}`, and text editor, declared as `{OfTextEditor20250728: &anthropic.ToolTextEditor20250728Param{}}`. Both are client-executed, so the application runs their calls. A loop that also includes server-side tools checks for `anthropic.StopReasonPauseTurn` ahead of the tool-use test and resends to continue.